# Worked example: a first session on Claude Code 2.1.326

A developer named Priya updates Claude Code to 2.1.326 and starts work. Her session passes through several of the release's interface changes.

She runs `/login`. The screen gives her a proper text field for the code. By mistake she pastes a web address, and the prompt tells her what to do instead while staying open; it would respond the same way to a pasted verification code. Her next attempt is a code that gets rejected, and the reason is printed under the field. She then pastes the right one.

Next she opens `/config`, where on/off settings read `on` or `off`, as they also do in `/memory` and auto mode setup. Across many dialogs, errors now start with ✘, warnings with ⚠ and confirmations with ✔.

In `/plugin`, her short terminal window still fits the Discover and marketplace lists. She scrolls with the mouse wheel and jumps with End; Home, PgUp, PgDn and clicks work there too. The Installed tab takes those four keys and clicks, and counts its hidden rows. One plugin shows up in the Errors tab, and when she uninstalls it from there, Claude Code asks before going ahead.

Later she presses Ctrl+C and stops her background agents. A stopped subagent is still listed, so the footer offers `↓ to resume subagent`.